**Scripted `claude plugin install`, nobody at the keyboard. How do I get past the helper command prompt?**

Pass `--yes`. In a non-interactive shell, that flag on `claude plugin install` or `claude plugin update` accepts the plugin entry's `headersHelper`, the command Claude Code runs to produce HTTP headers for the archive download:

```bash
claude plugin install my-plugin@your-marketplace --yes
```

For tighter control, use two steps. A run with `--json` displays the command and reports a `sha256`. On a later run, pass `--accept-command` with that `sha256`, and Claude Code accepts only the command the earlier run displayed. With `--accept-command`, Claude Code refuses the install or update if the command or archive URL has changed since, and even a change in the query string alone counts.